**Q: My PHP dashboard labels rate limits using `group_type`. Is that still the right field, and what else changed for rate limits around then?**

`group_type` is the deprecated field. Version 0.50.0 of the Anthropic PHP SDK (2026-09-18) added `group`, which carries a `display_name`, to rate limits and deprecated `group_type` in the same release. For dashboard labels, read `display_name` from `group`.

Ten days later, version 0.52.0 (2026-09-28) made a further change that applied to workspace rate limits in particular: it added `include_inherited` and `source`. You need at least 0.50.0 for `group` and `display_name`, and at least 0.52.0 for those two workspace additions.